A data analyst wants Claude Code to read and update the tasks that her team keeps in Asana. Before she begins, she asks a practical question: how will the tool prove to Asana that it is acting for her, and whose account will it use?

The Asana plugin for Claude Code relies on OAuth authentication with the user's own Asana account, and its marketplace listing describes this as the means of secure access to workspace data. In her case the connection is made with her account. The plugin also expects her to set up an Asana OAuth app of her own, a one-time step that she performs by running `/asana-setup` once the plugin is installed. After the account is connected, she can create tasks, search projects and track progress by writing requests in natural language.